**Waiting on releases while doing arithmetic by hand**

A home-renovation estimator calls Claude through Amazon Bedrock. Its developer keeps a list titled "try when it reaches us" and has written a growing pile of helper functions that compute tile counts and paint coverage outside the model.

Claude Platform on AWS, which Anthropic operates and customers reach through an AWS account, addresses both. New models and features are typically available the same day as on the Claude API, whereas Bedrock follows its own release schedule. More Claude API beta features can be switched on by sending the `anthropic-beta` header. Both gains are subject to the platform's feature limitations, so each item on the list should be checked against them. For the calculations, the platform offers code execution in Anthropic's managed sandbox, where code runs without the team hosting an environment for it.